A common misreading of the hillclimb v2 schema on Claude Platform is that the files in a run directory must already match it. They need not, because the schema specifies the built-in adapter's output. Case ids illustrate the looseness on the input side: a row in `results.jsonl` may identify its case with `prompt_id`, `id` or `case_id`, and any of the three is accepted. The function providing this tolerance is `adapter.load()`.